**Q: Do I need two separate Python functions, one for the initial Claude call and one for the fallback credit retry?**

One helper covers both. Fallback credit (beta, Messages API) goes through `client.beta.messages.create` in the Python SDK, with the beta in `betas` and a top-level `cache_control`. The expression `token or anthropic.omit` sends the token on the retry and leaves the parameter out on the first request, which has none.

```python
def send(
    model: str, messages: list[BetaMessageParam], token: str | None = None
) -> BetaMessage:
    return client.beta.messages.create(
        model=model,
        max_tokens=1024,
        cache_control={"type": "ephemeral"},
        messages=messages,
        fallback_credit_token=token or anthropic.omit,
        betas=["fallback-credit-2026-07-01"],
    )
```

Here `client` is `anthropic.Anthropic()`. Sharing the helper also puts the beta on both requests, as fallback credit requires.